Finding code is harder when a developer knows what it does but not the filename or the symbol it goes by. A plain-language question is often quicker than `grep` in that situation:

```
Where is user authentication handled? Show me the file and the key function.
```

The question names no path. Claude Code can answer it because it looks through the repository's files by itself, the same ability it uses to summarize a codebase or find its entry point.